Settings for a ski resort's snow-report service sit in a database table that the Java application reads at startup, the Claude key among them. As a workaround, a wrapper script copies that key into an environment variable before launching the program.

The script can go. The Anthropic Java SDK accepts a key directly in code through manual configuration: start with `AnthropicOkHttpClient.builder()`, pass the key to `apiKey()`, and call `build()`.

```java
import com.anthropic.client.AnthropicClient;
import com.anthropic.client.okhttp.AnthropicOkHttpClient;

AnthropicClient client = AnthropicOkHttpClient.builder()
    .apiKey("my-anthropic-api-key")
    .build();
```

The string `"my-anthropic-api-key"` is a placeholder for the Developer API key that the service loaded. This route is the alternative to `AnthropicOkHttpClient.fromEnv()`, which reads system properties or environment variables. The service should build one client and share it, because each client has a connection pool and thread pools that are more efficient to share between requests.